The Python, Java, Ruby and PHP SDKs for the Claude API read profiles from `~/.config/anthropic/` on Linux and macOS, even where `XDG_CONFIG_HOME` has moved the Anthropic CLI (`ant`) to `$XDG_CONFIG_HOME/anthropic`. PHP SDK versions earlier than 1.11.0 disagree with `ant` about the folder on Windows as well. An SDK may then overlook the `ant auth login` profile, failing with a credential error or a 401, or load an older login. To align them, copy the `Config dir` value from `ant auth status` into `ANTHROPIC_CONFIG_DIR`.